# Questions and answers: Anthropic Ruby SDK releases of September 2026

**When did each new model arrive in anthropic-sdk-ruby?**
The pair `claude-fable-5-1` and `claude-mythos-5-1` came first, in 1.68.0 (2026-09-01). Support for `claude-opus-5-5` followed in 1.73.0 (2026-09-22), and `claude-sonnet-5-5` in 1.74.0 (2026-09-28).

**Should rate limit code keep reading `group_type`?**
It was deprecated in 1.72.0 (2026-09-18), the release that added `group` with its `display_name`.

**Which release added `include_inherited` and `source`?**
Version 1.74.0 added both, on workspace rate limits.

**When did the Organization API endpoints become generally available?**
That happened in 1.75.0 (2026-09-30).

**What did the Admin API gain in that release?**
It gained Claude Enterprise analytics, spend limits, and RBAC groups and roles. Per-user usage and cost reports were added to its analytics. Plugins and Plugin Marketplaces were added too, and it became possible to remove a plugin's org-wide installation setting.

**Why are there two releases dated 2026-09-30?**
Versions 1.75.0 and 1.76.0 shipped on the same day. The one feature in 1.76.0 was the list spend limits endpoint, so an application pinned to 1.75.0 does not have it.

**Where does the relay token for an MCP tunnel come from?**
In the MCP tunnels beta, 1.75.0 returned the one-time relay `token` in the response to creating a tunnel.

**Can an application change a Tunnel's `transport`?**
No. The `transport` object that 1.75.0 added to Tunnel in that beta is read-only.